Dev built an in-house connector that lets Claude query his company's inventory system, and he wants to know whether its name, address, or tool names are visible to Anthropic.

Claude Code's usage telemetry in Claude Desktop on third-party (3P) sends a hash of each connector's name, each connector's address, and each tool's name. For connector and tool names in the Claude tab, hashing requires Claude Desktop 18.19841.1 or later.

Hashing has limits. Someone who guesses a name or an address can match that guess to its hash, so a predictable name like `inventory` is not well hidden. Claude Code can also send names without hashing in two cases: when Anthropic lists the connector publicly, and when a user runs a slash command that the connector provides. This telemetry is non-essential, and `disableNonessentialTelemetry` set to `true` stops it.